# How to connect the Rust MCP weather server to Claude for Desktop on macOS or Linux

Claude for Desktop is a Model Context Protocol (MCP) host, an application that MCP servers connect to. These steps take the Rust weather server, built on the `rmcp` crate in the MCP tutorial for revision 2026-07-28, from source code to a registered server.

1. **Compile the server.** Run the release build, which writes the binary to `target/release/weather`.

   ```bash
   cargo build --release
   ```

2. **Get the current app.** Install Claude for Desktop from https://claude.ai/download. If the app is already on the machine, update it to the latest version.

3. **Open the configuration file.** It is called `claude_desktop_config.json`, and you must create it if it is missing. With VS Code installed, use the command for your platform:

   ```bash
   # macOS
   code ~/Library/Application\ Support/Claude/claude_desktop_config.json

   # Linux
   code ~/.config/Claude/claude_desktop_config.json
   ```

   On Windows, the same file is at `$env:AppData\Claude\claude_desktop_config.json`.

4. **Register the binary.** Give the server a name under `mcpServers`, and set `command` to the absolute path of the compiled program:

   ```json
   {
     "mcpServers": {
       "weather": {
         "command": "/ABSOLUTE/PATH/TO/PARENT/FOLDER/weather/target/release/weather"
       }
     }
   }
   ```

   The entry tells Claude for Desktop two things: an MCP server named "weather" exists, and it starts by running the binary at that path.

5. **Apply the change.** Save the file, and then restart Claude for Desktop.